**I heard the Crustdata plugin for Claude searches over a billion profiles. Is that right, and does it cover companies too?**

Yes, according to Crustdata's listing in the Claude marketplace. The listing gives the reach of its people search and company search as 1B+ profiles and 60M+ companies, so companies are covered alongside individuals. Beyond those two searches, the listing names job postings, contact enrichment and job-change data as part of the plugin. All of these are used by asking Claude, so a request for people, companies or openings is made in the conversation itself.